Claude for Google Workspace, the beta add-on for Google Docs, Google Sheets and Google Slides, handles data under different terms depending on the plan. On consumer plans, data is handled according to Anthropic's Privacy Policy. On team and enterprise plans, it is handled according to Anthropic's Commercial Terms and DPA.